Ads that refresh on a schedule are the first case Runway intends to use for more independent agent work. Ads wear out quickly, and brands need more new ones to test than most teams can produce. Scheduled refreshes are the planned starting point of a broader aim, reported in Anthropic's Runway case study, in which Runway Agent, the company's Claude-powered creative agent, would carry jobs forward on its own.